New players of a tabletop campaign tracker have no session log yet, so the Python script that Claude runs to read it stops with an exception. On a shared machine, the same script also fails when the log can't be opened.

The script belongs to an Agent Skill (instructions for Claude bundled with executable scripts), and scripts in a Skill should handle errors explicitly. This pattern covers both cases:

```python
def process_file(path):
    """Process a file, creating it if it doesn't exist."""
    try:
        with open(path) as f:
            return f.read()
    except FileNotFoundError:
        # Create file with default content instead of failing
        print(f"File {path} not found, creating default")
        with open(path, "w") as f:
            f.write("")
        return ""
    except PermissionError:
        # Provide alternative instead of failing
        print(f"Cannot access {path}, using default")
        return ""
```

A missing log triggers `FileNotFoundError`: the function prints a message, writes an empty file and returns `""`. An inaccessible log triggers `PermissionError`: the function prints its own message and returns `""` without failing.